Sometimes a person just wants to get into a connected tool and bring in help later. No prompt to Claude is required for that: the tool can be opened directly, and a request for assistance can be made from the same screen at the point it is wanted. Anthropic introduced this direct opening of supported tools in its November 10, 2026 update to Claude's interactive connectors.